Account & Contact Research is the lookup feature of the Common Room plugin for Claude. The plugin's listing in the Claude marketplace says a user can look up any account or contact and get a clear picture of it. That picture includes buying signals, activity history, scores, CRM (customer relationship management) data, and enrichment from RoomieAI and Spark.